A data analyst named Priyanka opens the Code tab in Claude Desktop to clean up a folder of reporting scripts. She stalls at the empty prompt box, unsure what has to be decided now and worried about being stuck with a poor choice for the whole conversation.

Four choices come before the first message. In the row under the prompt box, she selects the environment (where Claude runs), the project folder, and the model. She also picks a permission mode, which determines how much autonomy Claude has. Then she types the task and presses **Enter**. Two of these choices stay open afterward: the permission mode and the model can both be changed during the session. If a new session shows the environment above the prompt box, or the prompt box in the middle of the window, the layout differs and has its own steps.